Marta runs a small pottery studio with a WordPress site that holds a blog, class pages and an online shop. She uses Claude for writing and wonders whether it could also work on the site itself.

The Claude marketplace lists a plugin for this, named Wordpress MCP. According to its listing, the plugin manages WordPress sites through the WordPress MCP Adapter, and its reach is described as "content, admin, WooCommerce, and more." That range matches Marta's three kinds of work: her blog and class pages are content, upkeep of the site is administration, and her shop runs on WooCommerce.

To get it, she opens the listing at claude.com/marketplace/plugins/wordpress-mcp and selects "Add to Claude," which opens in a new tab.